**Q: JSON body for adding a service account to a Claude workspace?**

Two parameters go in the body of `POST /v1/organizations/workspaces/{workspace_id}/service_accounts`, the Claude API's Create Service Account Workspace Member endpoint:

- `service_account_id` is a string holding the tagged ID of the service account to add, such as `svac_01SDCCSbTxrXDpWc1phhtcfK`.
- `workspace_role` is the role to assign to the service account in this workspace.

```json
{
  "service_account_id": "svac_01SDCCSbTxrXDpWc1phhtcfK",
  "workspace_role": "workspace_admin"
}
```

The workspace itself is identified in the URL through the `workspace_id` path parameter, so it does not belong in the body. The request must be authenticated with an OAuth access token that has the `org:admin` scope, because Admin API keys are not accepted here.